An update to a user profile's program status has its own event in the Claude API's webhooks, a beta feature. The event data identifies the profile that triggered it through `user_profile_id` and the organization through `organization_id`, and it includes a deprecated `id`. It has no `workspace_id` and no field for the status value. A handler recognizes the event when `data.type` is `user_profile.program_status_updated`, which corresponds to the object `BetaWebhookUserProfileProgramStatusUpdatedEventData`.